Browser microphone pseudo-streaming is the pattern that the Scribe skill of the partner-built Zoom plugin (anthropics/knowledge-work-plugins) describes for sending microphone audio to Zoom Scribe. Scribe is file-oriented, so the experience is modeled as repeated short uploads, not a long-lived stream. There are five steps: capture browser microphone audio with `MediaRecorder`, flush short chunks to the backend, submit each chunk through the async fast-mode wrapper, poll by request ID, and append transcript chunks in order. The skill limits the pattern to lightweight browser demos or rough incremental transcripts.